# Visible and hidden failures when preparing self-hosted Claude Managed Agents 0.20.0

Some preparation mistakes stop an upgrade of self-hosted Claude Managed Agents outright. Others let it proceed with the wrong result. The second group needs deliberate checks.

## Mistakes that stop the upgrade

- **Kubernetes, missing release value.** The server values file (`cma-server-values.yaml`) and each sandbox values file (such as `cma-values.yaml`) are copied to the new archive's top directory. Every copy needs `release: 0.20.0` at its top level, or `helm upgrade` fails.
- **Docker Compose, strict umask.** With a umask stricter than `022`, the new stack doesn't start. Running `umask 022` before extracting the archive prevents this.

## Mistakes that can go unnoticed

- **Kubernetes, stale image values.** Helm can report success while the old images keep running. The cause is a copied values file whose `image.tag`, `image.reference` or `image.references` still names them. Point those values to the images built and pushed from the new archive, tagged with its release number.
- **Docker Compose, inherited variables.** The server makes model calls with whatever values Compose passes from the terminal for three variables. Clear them in the terminal used for Compose commands:

  ```bash
  unset ANTHROPIC_BASE_URL ANTHROPIC_API_KEY ANTHROPIC_AUTH_TOKEN
  ```

- **Docker Compose, overwritten files.** Apart from `.env` and `compose.config.yaml`, copying an edited file from the old archive over its new counterpart throws away the new release's changes. Redo those edits in the new files.
- **Docker Compose, relative paths.** Files that you added yourself do get copied to the new Compose directory. Verify that relative paths in your own Compose files still work from the new location.